A volunteer who runs a community garden has scattered notes about spring planting days and wants a handout that looks finished. He has no design training and doesn't know how to arrange text and pictures on a page.

Gamma, a plugin in the Claude marketplace, addresses that gap. According to its listing, Gamma generates designed content from either prompts or notes, so his existing notes are a valid starting point, and so is a short written request describing the handout. The listing names three design features: smart layouts, customizable themes and AI visuals. Layouts cover the arrangement he is unsure about, a customizable theme lets him adjust the overall look, and AI visuals supply imagery. These are the listing's own claims about Gamma. He can add the plugin through the "Add to Claude" link on its marketplace page.